A neutral, untinted cell in a hillclimb eval report can mean the variant's difference from baseline is within noise. Heat-tinting depends on `.significant` in a `PairedDelta`, the case-by-case comparison against baseline for one criterion. To audit the figures behind that decision, look in the `paired` field of the `Variant` in the hillclimb/v2 `state.json`, nested as `{ [split]: { [metric_id]: PairedDelta } }`.